`GET /v1/organizations/api_keys/{api_key_id}` is the Retrieve API Key endpoint of Anthropic's Admin API. It takes the ID of one API key in your organization, placed in the URL path as `api_key_id`, and returns information about that single key as an `APIKey` object. The request must be made with an Admin API key. The response describes the key but never contains its secret value.

```bash
curl https://api.anthropic.com/v1/organizations/api_keys/$API_KEY_ID \
    -H 'anthropic-version: 2026-10-21' \
    -H "Authorization: Bearer $ANTHROPIC_API_KEY"
```